**Q: I cloned Anthropic's `commerce-agents` repository and found a folder called `merchant-agent/runtime-messages-api`. What does it actually do?**

That directory is the package `merchant_agent_runtime`, the turn loop that runs the merchant agent on the Messages API. The merchant agent is the one a business's staff use to run the back office. Its central class, `MerchantAgent`, builds the static prompt and the tool array once. Then, on every turn, it prefetches the merchant context and the memory facts, streams the model, executes tool calls concurrently through `merchant_agent.executor`, and yields events that the portal renders.